The tool names `browse_subreddit`, `search_reddit`, `get_post_details`, `user_analysis` and `reddit_explain` all belong to a single plugin in the Claude marketplace on claude.com. That plugin lets users browse Reddit directly in Claude Desktop, and these five tools are the set its listing shows. It is named Reddit MCP Buddy.